Claude for PowerPoint, the PowerPoint add-in for Pro, Max, Team, and Enterprise plans, shares context with Claude for Excel, Claude for Word, and Claude for Outlook. As a result, a single conversation can span the user's open deck, workbook, document, and inbox. Anthropic's guide "Work across M365 apps" gives the details of how this works.